**`ccr_agent_proxy_provisioning_link_revoked`**

The `ccr_agent_proxy_provisioning_link_revoked` activity records that an organization owner revoked an unfilled agent proxy provisioning link. Such a link is a one-time means for a teammate without the owner role to submit a credential into a Claude Code agent proxy profile. In the Compliance API feed at `GET /v1/compliance/activities`, the activity carries `link_id` for the link and `profile_id` for the agent proxy profile that the link targeted, for example `"capp_01HX..."`.